`browser.close()` shuts down a browser toolset instance in the Anthropic TypeScript SDK, and calling it is the developer's job. The beta tool runner (`beta.messages.toolRunner`) never closes the driver passed to it in `tools`, which means the same instance of a `browser_toolset_20260801` driver can be used for more than one run. A `finally` block is a natural place for the call.

```ts
try {
  // one or more toolRunner runs with tools: [browser]
} finally {
  await browser.close();
}
```